`max_tokens` and JSON field order both matter for prompt caching when Resumable Messages (beta) is used on Claude Models on Google Cloud (Google managed). On that platform, changing `max_tokens`, or the order of a request's JSON fields, can cause another cache write while a paused turn is being resumed. The parameter is spelled differently in some SDKs:

- PHP: `maxTokens`
- Java: `.maxTokens()`
- C#: `MaxTokens`
- Go: `MaxTokens`